**Choosing among the S3, Redis and Postgres session stores: what you must operate**

The repository of the Claude Agent SDK for Python (`claude-agent-sdk`) offers reference `SessionStore` adapters for three backends in `examples/session_stores/`. A `SessionStore` holds a mirrored copy of session transcripts. None of the three is packaged or maintained as production code, since they exist to validate the interface. Whichever you pick, you copy the file, install its backend client, and run `run_session_store_conformance` against it. One practical difference between them is the upkeep each one leaves to you.

**Pick S3 if you can manage retention at the bucket.** The adapter never removes objects by itself. An S3 lifecycle policy on the bucket/prefix is the way to expire transcripts. A `delete()` method exists and clears all parts of one session, though it is called only when you invoke the SDK's `delete_session_via_store()`. Transcripts on local disk under `CLAUDE_CONFIG_DIR` follow a separate path: the CLI's `cleanupPeriodDays` setting sweeps them independently.

**Pick Redis if you control eviction.** Configure `maxmemory-policy noeviction` or use a dedicated DB, because evicted session data disappears silently. The lists the adapter writes have no size bound. Expiry, if you need it, means subclassing the adapter and applying a TTL through `EXPIRE`.

**Pick Postgres if you can size a pool and schedule cleanup.** The `asyncpg` connection pool should be at least as large as the expected number of concurrent sessions, and it should not be shared with request-handler code that holds connections. The table grows without bound, so add a retention job of the form `DELETE WHERE mtime < ...`. Postgres `jsonb` also reorders keys. The protocol's contracts allow that, but it rules out byte-for-byte comparison of entries.